The `vault_ids` keyword in the Python SDK attaches a vault, a store of OAuth credentials, to a new Claude Managed Agents (beta) session. It takes a list and is passed alongside the agent ID and the environment ID:

```python
vault_session = client.beta.sessions.create(
    agent=agent.id,
    environment_id=environment.id,
    vault_ids=[vault.id],
)
```

Here `agent`, `environment`, and `vault` are resources that were created beforehand. The credentials serve MCP tools that require authentication. On Amazon Bedrock, most session samples need changes before they run.